"Can you trust what AI tells you?", a Claude Academy video tutorial, does not answer its own title with a plain "yes" or "no". It asks viewers to reframe the question into something more nuanced. In place of one verdict on AI, the video describes trust as a dial you turn, and it shows how to set your own level of scrutiny for the answers you receive.